Seconds, calls and tokens are the three units for limiting a Claude API task, and each suits a different problem. A limit on seconds, built from a task timeout plus the elapsed time shown to the model, fits when a user is waiting. A limit on calls, made of a per-task cap and a last-call message, fits when loops are the risk. A limit on tokens, through `max_tokens` and a task budget, fits when replies run long.